**Q: Is the Claude Enterprise Admin API sign-out a kind of remote wipe? I'm hoping it clears local data and disconnects the person's Cowork machine.**

It does neither. `POST /v1/organizations/users/{user_id}/sign_out`, which is in beta, deletes nothing that is already stored on a device, so whatever sits on a lost laptop or phone remains there. Computers that the person linked to Cowork also stay linked after the request.

What you do get is the end of the person's sign-in sessions, their trusted devices (those registered as trusted for sensitive actions), and the OAuth tokens issued for your organization. Plan for local data and Cowork links separately when you handle a lost or stolen device.